The Claude Rust SDK, in public beta as of December 16, 2026, accepted three kinds of credentials: an API key, Workload Identity Federation, or a profile from the `ant` CLI. An API key was one option among the three and was not mandatory. Once authenticated, Rust code could use typed requests and responses, streaming, structured outputs, retries, pagination, and OpenTelemetry tracing. Until version 1.0, minor releases of the SDK could include breaking changes.